# Design note: permission dialogs for an app that runs in `auto` mode

**Context.** Our app uses the Python Agent SDK (`claude-agent-sdk`) and has a person at the screen. We compared two permission modes. With `"dontAsk"`, calls that would otherwise prompt are denied. With `"auto"`, a model classifier reviews actions such as shell commands and network requests. We chose `"auto"`, since we want that review.

**The case to design for.** Claude Code can ask our `can_use_tool` callback in place of auto mode's safety check. The `ToolPermissionContext` passed to the callback signals this by setting `auto_mode_unchecked` to `True`. The field requires Python Agent SDK 0.2.194 or later.

**Dialog contents.**

- Heading: `title`, the full sentence such as `Claude wants to read foo.txt`, when it is present.
- Subtitle: `description`.
- Button text: `display_name`, a brief noun phrase such as `Read file`.
- Path line: `blocked_path`, filled when a file path triggered the request, for instance a Bash command touching a location outside the allowed directories.
- Reason line: `decision_reason`, which says why the request arose. If a PreToolUse hook answered `"ask"`, its `permissionDecisionReason` is forwarded here.

**Rules when `auto_mode_unchecked` is `True`.** The dialog shows the `decision_reason` text to a person and says outright that auto mode did not check the call. It hides the "remember this" option, because a `PermissionResultAllow` applies to that one call only and Claude Code drops any `updated_permissions` we return.